**Q: When Claude builds an app through the Floot plugin, which tools does it have for handling projects and changing code?**

The Floot plugin, listed in the Claude marketplace for building and hosting websites and mobile apps, includes eight tools whose names point to projects, files and code. Two refer to projects: `create_project` and `list_projects`. Four refer to files: `list_files`, `edit_file`, `copy_file` and `delete_file`. The remaining two are `apply_patch` and `add_dependency`. A Floot project is where Claude writes an app's code after you describe what you want, according to Floot's listing. These eight are only part of the plugin's tool list, which also has entries such as `execute_sql` and `publish_app`.